Claude Opus 5.6 and Claude Sonnet 5.6 compare with Claude Mythos 5.1 as follows:

| Model | Input / output per MTok | Reliable knowledge cutoff | Default effort (Claude API) |
| :-- | :-- | :-- | :-- |
| Claude Sonnet 5.6 | $2 / $10 | October 2026 | `medium` |
| Claude Opus 5.6 | $4 / $20 | October 2026 | `medium` |
| Claude Mythos 5.1 | $10 / $50 | June 2026 | `high` |

MTok means million tokens. All three have a 1M-token context window and a 128K max output on the synchronous Messages API.